**I strip thinking blocks from my agent's history once a turn ends, since Claude starts its reasoning from scratch on the next user message anyway. Correct?**

That assumption is mistaken. A tool-using agent on the Claude API can carry its reasoning across a conversation. Anthropic's example "Build an agent that thinks across tool calls" shows it with a small inventory agent that keeps its reasoning from one turn to the next.

Thinking blocks are the parts of a response that hold Claude's thinking. You must send them back during a tool loop. In other turns, sending them back is recommended, because the models that keep earlier blocks use that reasoning. Which earlier blocks are kept depends on the model. If you switch to another model or platform, send the blocks unchanged: the API drops a block that the model can't read and doesn't bill it.